A tutoring site uploads students' worksheet photos so that Claude can discuss them over several turns. Months later, the developer lists the uploads and finds photos from lessons that ended long ago. He had assumed that they vanished when each chat closed.

This is how retention works in the Files API, the Claude Platform feature that stores uploads under a `file_id`. A file stays until one of two things happens: someone explicitly deletes it, or it reaches its configured expiration. Files are not scoped to a conversation or session, so the end of a lesson removes nothing.

He writes a cleanup job that lists files and deletes those from finished lessons. Both operations are free, and file-related API calls are limited to approximately 500 requests per minute. Cleanup also frees space, since an organization that reaches the 1 TB storage limit gets a 400 error.